**December 15, 2026 and sign-in methods**

By December 15, 2026, email magic-link sign-in has to be turned off, and every account able to sign in to the granted workspace or hold its credentials has to use a phishing-resistant factor: a passkey, smartcard/PIV, or FIDO2/WebAuthn security key. SMS, voice, emailed codes, authenticator-app codes, and push approvals do not count as such. Before that day, the same accounts still need multi-factor authentication enabled, starting when access begins. This schedule, with its Cutoff Date, is the MFA requirement for Defense Access in Anthropic's Cyber Verification Program.